To find out whether a principal investigator or committee judges a project by the same standard, a scientist can raise the matter directly. They say they want to be aligned on how the work should be evaluated, name the framework they have in mind, give their score on each of its two axes, ask whether the other person agrees or sees it differently, and explain the downstream implications. Anthropic's bio-research plugin describes this exchange as the alignment conversation, in its Optimization Function Selection skill.